**New to this: do I need to keep track of the conversation when using the tool runner in Claude's SDKs?**

Usually you don't. The beta tool runner maintains its own message history, and after every turn involving tool calls it adds the assistant message along with any tool results.

Managing the history yourself, called taking over message history, is useful in three situations: retrying a turn by throwing away the response and resending, inserting a follow-up message, or constructing the tool result in your own code. You take over by modifying the runner's messages from within the loop body. The method varies by SDK, for example `append_messages()` in Python and `pushMessages()` or `setMessagesParams()` in TypeScript.